**Decision guide: acting on owner-liveness-sweep findings**

The `owner-liveness-sweep` action in anthropics/claude-plugins-community checks the plugin marketplace's external github.com entries and sorts what it finds into six classes. The baseline mentioned below is the committed record of each owner login's GitHub account id.

**Is the finding `identity_changed`?** A recorded owner login now resolves to a different GitHub account id than the baseline holds. No other class fails the run. Review every entry under that owner before any further bumps.

**Is it `owner_missing`?** This class is reported. The owner login no longer resolves, because it was deleted or renamed away. Check the disposition:
- `verify-successor`: the owner's repos still resolve at a canonical successor location, typically after a publisher rebrand or transfer. Verify the successor, then refresh/re-pin the listing.
- `review`: no repo resolves either. Review the entries themselves.

**Is it `repo_moved`?** This class is also reported. The repository's canonical `nameWithOwner` no longer matches the listed owner, which indicates a rename or transfer redirect. Review or refresh the listed URL.

**Is it `repo_missing`?** The repository no longer resolves because it was deleted or made private. The sweep reports it.

**Is it `unbaselined`?** A live owner is not yet in the baseline. This info-level finding is normal after new entries merge, and the `refresh` mode folds the owner in.

**Is it `baseline_orphans`?** The baseline still lists owners whose entries have left the corpus. This too is info-level, and `refresh` prunes them.